Oskar wrote a loop that fetches one day at a time and totals lookups versus edits for April through June 2026, skipping any blank day. The result is labelled as a full quarter, yet it reflects only about a month.

The beta Get Connector Usage endpoint (Claude Enterprise plan, `read:analytics` scope) returns `read_call_count`, `write_call_count` and `unclassified_call_count` as null, never 0, when the read/write split is not enabled for the organization or the day predates 2026-05-29. Summing per-day values is the correct way to total a range, but a window extending before 2026-05-29 must be treated as null and not summed over its covered days alone. Rollup mode, using `starting_date` and `ending_date`, applies both rules server-side, so Oskar can drop the loop and request a covered window:

```bash
curl "https://api.anthropic.com/v1/organizations/analytics/connectors?starting_date=2026-06-02&ending_date=2026-07-01" \
    -H "Authorization: Bearer $ANTHROPIC_API_KEY"
```